Remember, the continuous-memory plugin for Claude Code, acts at the start of each session by injecting relevant memory into Claude's context, the text that Claude has available while working. The injection is automatic. A user who has installed the plugin can simply start a new session, and its marketplace listing says Claude will already have context from the previous work.